A property-listing service written in Go lets a Claude Managed Agents session draft descriptions, and it stops reading after a fixed five-minute timer. Short jobs waste time and long ones get cut off.

The session's event stream already signals when to stop. With the Anthropic Go SDK (these calls live under `client.Beta`), two events end the loop. One is `BetaManagedAgentsSessionStatusTerminatedEvent`. The other is `BetaManagedAgentsSessionStatusIdleEvent`, provided its stop reason type is something other than `"requires_action"`, a value meaning that the session awaits the client.

```go
events:
for stream.Next() {
    switch event := stream.Current().AsAny().(type) {
    case anthropic.BetaManagedAgentsSessionStatusIdleEvent:
        if event.StopReason.Type != "requires_action" {
            break events
        }
    case anthropic.BetaManagedAgentsSessionStatusTerminatedEvent:
        break events
    }
}
```

Here `stream` is the value returned by `client.Beta.Sessions.Events.StreamEvents`. The timer can be removed, and `stream.Err()` is checked once the loop exits.